A code review tool keeps its agent definitions in a repository, and a CI job pushes them on every merge. Worried about filling the history with identical entries, the developer has started writing a comparison step that skips the push when nothing differs.

Claude Managed Agents (beta) already handles this through no-op detection. An agent is a versioned configuration, and an update generates a new version only when the configuration changes. If the update makes no difference relative to the current version, no version is created and the existing one is returned.

```python
result = client.beta.agents.update(
    agent.id,
    description="Writes and reviews code.",
)
print(result.version)
```

Running this Python call a second time, with nothing changed in between, prints the same version number. The CI job can push unconditionally without adding duplicate versions.